Lamar maintains a proxy in front of Claude for a game studio. He wants the app to tell the identity provider explicitly which service an access token is for.

In Claude Desktop on 3P, the `resource` string in the `inferenceGatewayOidc` object holds the access-token audience of the gateway or proxy. It takes an https URL or an AD FS relying-party identifier. Two conditions apply: `bearerTokenType` must be `access_token`, and the identity provider must support RFC 8707. For Entra ID it stays unset, because the scopes decide the audience there.

```json
{
  "clientId": "<client-id>",
  "issuer": "https://idp.example.com",
  "bearerTokenType": "access_token",
  "resource": "https://gateway.example.com"
}
```

Lamar should warn the studio before he rolls this out, since users must sign in again after `resource` changes.